A Slack thread that has gone quiet, a deploy that has just gone live and a decision waiting on someone's call are all things Claude can raise without being asked. It brings the quiet thread back up, posts about the deploy and tags the person who has to decide. Anthropic describes this proactive behavior as part of Claude Tag, its @Claude product for Slack.